**Q: I want my Windows app to act as the microphone in a Zoom meeting. Which class do I implement, and what gets called on it?**

Implement `IZoomSDKVirtualAudioMicEvent`, the virtual microphone interface of the Zoom Windows Meeting SDK. The Zoom plugin's example in anthropics/knowledge-work-plugins includes it through `<rawdata/rawdata_audio_helper_interface.h>` and overrides four callbacks: `onMicInitialize`, `onMicStartSend`, `onMicStopSend` and `onMicUninitialized`.

The first one gives you an `IZoomSDKAudioRawDataSender*`, which you store so that you can send audio later:

```cpp
void onMicInitialize(IZoomSDKAudioRawDataSender* pSender) override {
    audio_sender_ = pSender;
    std::cout << "Virtual mic initialized" << std::endl;
}
```

In the example, `onMicStartSend` begins playback on a separate thread, `onMicStopSend` ends it, and `onMicUninitialized` sets `audio_sender_` to `nullptr`.